The path `/v1/compliance/organizations/{organization_id}/security_posture` on `https://api.anthropic.com` belongs to Claude Platform's Compliance API and answers `GET` requests with an organization's Security posture results. Those results are a list of entries, one per security control, such as single sign-on or directory sync. Coverage extends to most of the organization's controls rather than all of them, so the list should not be read as complete. Each control is evaluated when the request arrives, which means the response describes the organization at that moment.